# Decision Guide: QuickDesign's CLI Path or MCP Path

QuickDesign offers two ways into the same backend. The CLI path uses the `quickdesign` binary on the user's machine. The MCP path uses a remote server at `https://app.quickdesign.io/api/mcp`, which claude.ai users add as a custom connector with no local binary. The quickdesign skill in the anthropics/claude-plugins-community repository gives the agent guidance for choosing between them.

**Is the user's path unknown?** The skill instructs the agent to ask: "Are you running this in Claude Code (with the CLI installed) or in claude.ai (web)?" The reply settles which surface the agent calls into.

**Is the user a power user?** The skill names the CLI / Claude Code surface as the canonical path for such users, and every existing skill rule applies there as written.

**Is the user unable or unwilling to install the CLI?** The MCP path exists for this group. The skill describes it as a strict subset of capabilities.

**Is the user on claude.ai's free tier?** The custom-connector feature is plan-gated to Pro/Max/Team, which the skill gives as the likely reason a connector never appears. Free-tier users should take the CLI path.

**Did an MCP tool return `403 forbidden`?** The likely cause is that the tool needs a paid plan or a specific scope and the user's account lacks that entitlement. The skill notes that this is the same as in the CLI.